**Textbook passage: provisioning and renewal of MCP tunnels under Helm**

A tunnel's credentials have two kinds of upkeep, and the setup component of MCP tunnels (in research preview on Claude Platform) gives each kind a subcommand. Provisioning belongs to `setup init`, which attaches to a tunnel or creates one and supplies it with a certificate authority (CA), a server certificate and a tunnel token. Renewal belongs to `setup renew-cert`, whose only product is a new server certificate.

The flag lists follow from these jobs. `setup init` has five flags. It needs to know where the Claude API is (`--api-url`), which tunnel to use (`--tunnel-id`), where to write (`--output`), how long the server certificate lasts (`--cert-duration`) and whether the token should rotate (`--token-version`). `setup renew-cert` has three. It keeps `--output` and `--cert-duration` and adds `--renew-before`, which skips renewal while the existing certificate has more than the given duration remaining. The URL, tunnel and token flags are absent from it.

In a Helm deployment an operator can leave the invocation to the chart, whose hooks and CronJobs run the component. Two values that the chart passes are useful to remember when inspecting a cluster:

| Flag | Value passed by the Helm chart |
| --- | --- |
| `--output` | `k8s-secret:<release>` |
| `--token-version` | `1` as the initial value |

For a release named `tools`, the first row resolves to `k8s-secret:tools`. That row covers both subcommands, while the second concerns `setup init` alone, because `setup renew-cert` has no `--token-version` flag.